**I'm wiring my deploy pipeline to a Claude Code scheduled task with an API trigger. Can I close the token popup and look the token up later?**

Copy it first. When you create a cloud scheduled task with **API** selected as its trigger and click **Create**, the **API token** dialog opens and displays the token a single time. Once you close that dialog, the token isn't shown again. Your pipeline needs it, because an API trigger fires when a caller sends an HTTP POST to the task's own endpoint with a bearer token. If you did close the dialog too early, you can generate a new token. Cloud scheduled tasks in Claude Code are in research preview, and their API surface may change.